**Finding only the failed deployment runs**

Someone troubleshooting a Managed Agents deployment (beta, Claude API) often wants just the runs in which session creation failed. Those records carry a non-null `error`, and `GET /v1/deployment_runs` selects them when the boolean `has_error` query parameter is `true`. The opposite value, `false`, picks out the runs that succeeded and have a non-null `session_id`. With no value supplied, the list is not filtered by outcome.

```bash
curl "https://api.anthropic.com/v1/deployment_runs?has_error=true" \
    -H 'anthropic-version: 2026-10-21' \
    -H 'anthropic-beta: managed-agents-2026-04-01' \
    -H "Authorization: Bearer $ANTHROPIC_API_KEY"
```